**Claude Enterprise MCP tunnel, Docker Compose. Coworker just ran a test tool call. Which log, what command?**

Read the log of `mcp-proxy`, the proxy in the tunnel stack, and filter it for finished requests:

```bash
docker compose logs --since 2m mcp-proxy | grep "request completed"
```

Timing matters here. Run the command within 2 minutes of the tool call, because `--since 2m` limits the output to that window. If more time has passed, ask your coworker to have Claude use the connector's tool again in claude.ai, then rerun the command. In the output, look for the line that belongs to your connector and check the status that your MCP server returned.